The thinking type `between_tools` applies to Claude Sonnet 5.5 (`claude-sonnet-5-5`) in the Claude Messages API. It turns off up-front thinking, which is the thinking that comes ahead of the response. Two conditions go with it: the `thinking` object carries no field other than `type`, and `effort` is `high` or below. The `disabled` type is not a substitute on this model, because it returns a 400 error.

```json
{
  "model": "claude-sonnet-5-5",
  "max_tokens": 1024,
  "thinking": {"type": "between_tools"},
  "output_config": {"effort": "medium"},
  "messages": [{"role": "user", "content": "Rename these variables to snake_case."}]
}
```